At a logistics company, a data architect finds that the meaning of "on-time delivery" sits in one place, the rules for counting it in another, and the shipment records in several systems. He wants these pieces tied together so that an AI agent can use them as a whole. Jedify, a plugin in the Claude marketplace, addresses this kind of problem. According to its listing, Jedify gives users and their AI agents a governed context layer over the organization's data and knowledge. It builds that layer by connecting five kinds of things: metrics, entities, business rules, terminology and source systems. The connected result is what Jedify calls a living "Context Graph." The architect's scattered pieces, a term, its counting rules and the systems holding the records, match kinds of material the listing names.